**Q: I run two Claude Managed Agents environments on one EKS cluster, each with its own `cma-sandboxes` release. Does it matter which one I uninstall first?**

It does. `helm uninstall` takes the release's dispatcher, its network policies and what the chart keeps outside the namespace. Outside the namespace are the cluster-wide binding that lets the dispatcher ask the cluster who a sandbox's token belongs to and, on `eks`, the RuntimeClass when that release created it.

A RuntimeClass belongs to the whole cluster. Your first release created it, later releases were installed with `--set runtimeClass.create=false`, and the sandboxes of every environment run under it. Remove the release that created the RuntimeClass last. For either release, delete the warm pool and sandbox claims and wait for the sandboxes to disappear before uninstalling, because the network policies must outlast them.